**I keep seeing "MCP client" in tutorials. What does that piece actually do?**

In the Model Context Protocol (MCP), the client is the communication bridge between your application's server and MCP servers. An MCP server is the component that provides tools, such as an MCP server for GitHub. When your application wants to reach those tools, it goes through the MCP client, which serves as the access point to everything the MCP server offers. If your server needs to know which tools exist, it asks the MCP client. If it needs one of them run, it asks the MCP client for that too, and the client does the talking to the MCP server.